**Better availability for Claude Code on Google Cloud**

Moving to the region `global` is worth considering when Claude Code, running on Claude Models on Google Cloud (Google managed), needs better availability. Anyone using a regional endpoint should confirm that the region supports both the primary model and the small, fast model, not only one of them. These two steps are the response when Agent Platform returns a 429 error to Claude Code.